**Troubleshooting: advisor tool surprises in the Claude Messages API**

These entries cover the beta advisor tool (type `advisor_20260301`, header `advisor-tool-2026-03-01`), which lets an executor model consult a stronger advisor model server-side.

*The response has an advisor `server_tool_use` block but no result.* The call is dangling: it was requested and has not run yet. Check `stop_reason`.

- With `"pause_turn"`, none of your client tools is waiting for a result in that turn. Resume the turn and the advisor runs.
- With `"tool_use"`, the executor also called one of your own tools in that turn. Run it and send the `tool_result` blocks. The pending advisor call executes at the start of that next request.

*Advisor costs rose, and advisor-side caching keeps missing.* Look at context editing. A `clear_thinking` setting whose `keep` value is anything but `"all"` shifts the transcript quoted to the advisor each turn, so cached prefixes stop matching. The advice is as good as before, and only the cost suffers. Set `keep: "all"`. The problem can occur with no explicit configuration: when thinking is on, Opus models before Claude Opus 4.5, Sonnet models before Claude Sonnet 4.6, and Haiku models through Claude Haiku 4.5 default to `keep: {type: "thinking_turns", value: 1}`.

*The agent uses `clear_tool_uses` alongside the advisor.* That context editing strategy is not fully compatible with advisor tool blocks.

*Advisor tokens seem absent from batch results.* Batch processing does support the advisor tool, and each batch item reports its own `usage.iterations`. Top-level `usage` counts only executor tokens, so look for iterations with `type: "advisor_message"` in each item.